**Advertising old and new support side by side**

Before a release, Rafael reviews what his museum's archive-digitization server announces to Model Context Protocol (MCP) clients. To play safe, a colleague left the older declarations for long-running jobs in place and added the new one next to them on protocol version `2026-06-30`.

That combination breaks the rules of the Tasks extension. SEP-2663 (created 2026-04-27, Final) says these capability declarations from the `2025-11-25` experimental feature are not part of the extension:

- `tasks.requests.*`
- `tasks.cancel`
- `tasks.list`

A server that previously advertised them MUST migrate to declaring `io.modelcontextprotocol/tasks`. It also MUST NOT keep advertising the legacy capabilities under any protocol version that includes the extension. Rafael therefore removes all three from what the server announces on `2026-06-30` and declares `io.modelcontextprotocol/tasks` there.